Where to send an unclear naming question

A game studio has a level-design helper built on Claude Managed Agents (in beta) and plans to show it at a trade fair. The booth banner would carry a slogan that mentions Claude, and the wording matches neither the allowed nor the disallowed examples that the developer knows. Before printing, she wants an answer from Anthropic and is unsure whom to ask.

Questions about branding compliance for Claude Managed Agents go to the Anthropic sales team, at https://www.anthropic.com/contact-sales.

She can rule some things in or out first. "Claude Agent", "Claude" within a menu labeled "Agents", and "{YourAgentName} Powered by Claude" for an existing agent name are allowed. "Claude Code", "Claude Cowork", their "Agent" variants, and visuals that mimic Claude Code are not. Her slogan falls outside those lists, so it is a question for the sales team.